**`products[]`, `models[]`, and `actor_ids[]` filters**

These three parameters narrow what the Claude for Government Analytics API (beta) returns.

- `products[]` takes `desktop` (Claude Desktop), `claude_code` (Claude Code), or `m365` (Claude for Microsoft 365).
- `models[]` takes up to 100 models, named as they appear in the response.
- `actor_ids[]` takes up to 100 members, given by the `user_id` in the response.

A misspelled model or member ID produces no rows rather than an error.

```
products[]=claude_code&models[]=claude-sonnet-5-5
```